Suppose a job asks Claude twenty questions about one long document and wants each question to reuse the cached text. Firing all twenty at the same instant leaves them nothing to read, because no response has begun yet. Sending a single question first and holding the other nineteen until its response arrives lets those nineteen hit the cache. The reason is a rule of Claude prompt caching: a cache entry becomes available only once the first response has started.